The onboarding notes at Martin's logistics company tell every developer to export a bigger token limit before launching Claude Code, all because one MCP tool returns long text reports. People forget, and Martin, who owns the server, keeps getting asked about it.

He can drop that step by declaring `anthropic/maxResultSizeChars` in the `_meta` of the tool's `tools/list` entry. For text content, Claude Code applies that annotation independently of the `MAX_MCP_OUTPUT_TOKENS` environment variable, which otherwise caps MCP output at 25,000 tokens by default. Users of the annotated tool leave the variable alone.

Images are the exception. Martin's second tool returns route maps as image data, and such tools remain subject to the token limit even when annotated. For that tool, developers who need more room still run:

```bash
export MAX_MCP_OUTPUT_TOKENS=50000
claude
```